# Decision Guide: Connectors Alone, or Claude for Financial Services?

A finance team planning to use Claude for investment analysis can sort its needs with three questions.

**1. Is the goal to get a model built from current data?**
Connectors cover this. A connector gives Claude access to an outside platform, and the connector library in Claude's settings lists tools from financial partners. After enabling connections such as S&P Global, Daloopa, and Box, the team tells Claude which deal it is evaluating. Claude returns working spreadsheets for the analysis.

**2. Does the team want specialized analytical Skills?**
Claude for Financial Services supplies these. Its Skills are specialized for institutional-grade analysis and frameworks, with financial analysis and valuation among the areas they address.

**3. Does the team want expert help putting Claude to work?**
This also points to Claude for Financial Services, which includes expert implementation support. Tailored onboarding, training, and best practices are the ways that support is delivered.

| Need | Where to look |
|---|---|
| Pull data from financial platforms into a spreadsheet model | Connectors to financial data tools |
| Skills for valuation or financial analysis at an institutional grade | Claude for Financial Services |
| Tailored onboarding, training, and best practices from experts | Claude for Financial Services |

Choosing Claude for Financial Services does not mean giving up data access. The offering adds expanded services on top of Claude's ability to connect to financial data tools, and financial data connections are one of the things it includes.